**Moving our worker to Claude Platform on AWS: what changes for auth?**

*We've run self-hosted Managed Agents sandboxes against the Claude API with `ANTHROPIC_ENVIRONMENT_KEY`. I planned to copy the key over and be done.*

The credential changes. When you use Claude Managed Agents (beta) through a cloud platform, the self-hosted worker authenticates with that platform's credentials in place of the environment service key, `ANTHROPIC_ENVIRONMENT_KEY`. This holds for Claude Platform on AWS and for Claude Models on Google Cloud (Anthropic managed).

The move also brings a placement rule that applies on every cloud platform: run tool calls where they can reach neither the worker's cloud credentials nor the cloud metadata server. Tools run with whatever permissions your process has, so check what a `bash` command from the agent could access before you deploy.